The `build-mcp-server` skill in Anthropic's mcp-server-dev plugin says when elicitation, the Model Context Protocol (MCP) feature that renders a native form from a flat JSON schema, is no longer enough. It advises escalating to the interactive widgets of the `build-mcp-app` skill when a tool needs any of four things: nested or complex data, scrollable or searchable lists, visual previews, or live updates.